A bookkeeping startup's agent fixes broken spreadsheet-import scripts, with a cheaper Claude model doing the work and a stronger one available through the advisor tool (beta). Someone turned the cheaper model's effort down, expecting the advisor to cover any slips. Fix rates dropped, and requests for advice nearly vanished.

Lowering the effort of the executor, the model that runs the loop, can collapse its consult rate. Anthropic saw this on SWE-bench Pro in measurements on earlier models: one pairing consulted on most tasks at the default effort and on few once effort was lowered. It then scored below the executor running alone at its default effort.

The remedy is to restore the executor's effort. Logging consultations per task before and after any effort change lets the team spot the collapse.